**Procedure: probing the Claude Messages API to test a claim about cache retention**

Use a probe when someone asserts that a certain change keeps the prompt cache. It is required when the assertion comes from a first-party product surface, because those surfaces have a different serving path and their results do not apply to API customers. The steps below test a mid-conversation change of the top-level effort setting, which shapes the rendered prompt and so can invalidate some or all of the cache.

1. **Establish a healthy baseline.** Confirm that the requests set cache breakpoints and that nothing dynamic sits in the cached prefix (the reused opening part of the prompt). Then confirm that responses report a `cache_read_input_tokens` value above zero. A probe that starts from a broken cache cannot show anything.
2. **Send control requests.** Continue several conversations through the API at unchanged effort, and record the usage fields of each response.
3. **Send test requests.** Continue other conversations with the top-level effort switched and everything else held constant.
4. **Compare the groups.** Count how many requests in each group read from the cache and how many were billed for the prefix again.

An earlier probe of this design gives a point of reference. It ran against the raw API on a current top-tier Claude model. All three effort switches caused the full prefix to be billed again, while none of the nine same-effort continuations did. Your own probe shows whether the model and settings in your app behave the same way.